Some platforms keep their buckets and encryption key in one Google Cloud project and call Claude from another. Enrollment in Enterprise Frontier Safeguards (EFS, beta) for Claude Models on Google Cloud (Google managed) concerns the calling project, and it starts with Anthropic, then moves to Google. To find the switch, sign in to the Verification Portal, look under **Programs** for **Enterprise Frontier Safeguards**, and turn the project on beneath **Google Cloud projects**. Ask the Anthropic account team when it doesn't show up there.